**`created_at` and `updated_at` filters on Get chat messages**

`created_at` and `updated_at` are optional query objects on the Claude Compliance API endpoint `GET /v1/compliance/apps/chats/{claude_chat_id}/messages` (Get chat messages). The first filters messages by when they were created, the second by when they were updated. Each object accepts four optional fields holding RFC 3339 date-times:

- `gt`: after the time
- `gte`: at or after the time
- `lt`: before the time
- `lte`: at or before the time